Product sheets, pricing guides and playbooks at Rekha Zhang's company are spread across Notion, SharePoint and an old Box account. As sales enablement lead, she wants to know which of these Anthropic's sales plugin can reach.

They all fall under the plugin's "Docs and knowledge base" category, whose shared placeholder is `~~knowledge base`. The included servers are Google Drive, Notion, Atlassian (Confluence) and Microsoft 365 (SharePoint). SharePoint comes through the Microsoft 365 connector, which needs setup at the organization level: an admin enables it in Claude before people can sign in.

Box is named as another option, along with Dropbox and Guru. The skills refer to the category and not to a product, so any MCP server in it works. Rekha can use the included Notion server, ask her admin to enable Microsoft 365, and connect a server for Box.